The LawVu integration for Claude lists four tools for matter conversations. Two of them create: `create_matter_conversation` and `create_matter_conversation_message`. The other two delete: `delete_matter_conversation` and `delete_matter_conversation_message`. LawVu, found in the Claude marketplace, describes itself as the legal operating system for in-house corporate legal teams, with matter management among its functions.